**A teammate's skill works on her machine, but on my Windows laptop Claude Code says it "requires bash" and does nothing. What's going on?**

The skill's frontmatter contains `shell: bash`, and bash isn't available on your machine. This happens on Windows without Git Bash. Claude Code fails the invocation before running any injected command (the `` !`<command>` `` placeholders that gather data for the skill) and shows:

```
Skill <name> requires bash (`shell: bash` in frontmatter) but Git Bash was not found
```

It is the one combination of `shell` key and environment that fails outright. Every other combination runs through the Bash tool or the PowerShell tool. Making Git Bash available satisfies the requirement. Without `shell: bash` and without bash, the commands run through the PowerShell tool.